A traveller who finds an Indian Railways class waitlisted can ask Claude for confirmed alternatives, which may involve a nearby halt, a different day, a different class or a different train. The same conversation can cover seat availability and fares for a class. One limit applies overnight: between roughly 11:45 PM and 12:20 AM IST, IRCTC runs its nightly maintenance and seat checks stop. RailCore is the Claude connector that provides these seat and fare lookups.